"Identity through a proxy is the last hop's" is an item in the `incident-investigate` checklist of Anthropic's claude-tag-oncall plugin. It addresses a permission error that "can't be happening" because the caller is plainly granted access. The checklist explains that the receiver sees the identity of the last hop, such as a proxy or a forwarding service account, not the originator's. It says to read the receiver's own log for the principal that actually arrived before touching any grant.